To match an on-chain payment to an ERP invoice or bill, Claude needs the transaction's sub-transactions along with the transaction itself. TRES exposes these under the `children` field, which carries `amount`, `balanceFactor`, `isInternalTransfer`, `fiatValue`, `sender`, `recipient` and `asset`. They are retrieved by passing the user's hash as the `identifier`:

```graphql
transaction(identifier: $hash, currency: "usd", limit: 1)
```

This lookup opens Branch A, the path for users who start from a transaction hash, in the `tres-invoice-bill-matching` skill of the TRES Finance plugin for Claude Code.